An infrastructure engineer, Olu, has been asking colleagues whether Claude "seems to be getting checked" when it runs commands unattended. The answers are guesses, and he wants evidence for each model the company offers.

His company runs Claude Desktop on 3P with the Claude API, and the unattended runs are Auto mode sessions, whose actions the model provider reviews on request. The procedure **Test Auto mode checks on one device** gives him a definite answer. Olu begins at the step **Start a Code session in Auto mode** and repeats the procedure for each model that users can select. He then reads the diagnostic report. The test passes when the report shows a `verdict` line and doesn't show a `no_verdict` line. He should finish before February 16, 2027, when Claude Code's built-in safety check, the fallback for actions that the provider doesn't review, ends.